**Organization settings > Tunnels for Claude Enterprise Owners**

**Organization settings > Tunnels** (https://claude.ai/admin-settings/tunnels) is the claude.ai location from which an Owner opens an MCP tunnel's page in Claude Enterprise. "Owner" here covers both the Owner and Primary Owner roles. Two repair actions connected with the tunnel come with a condition: running setup, and revoking a certificate authority (CA). Take either one only when a documented step or fix directs you to it.